**Command card: three commands for a GKE install of `cma-sandboxes`**

Anthropic's `cma-sandboxes` Helm chart runs one self-hosted sandbox per Claude Managed Agents (beta) session. On Google Kubernetes Engine (GKE), the cluster's DNS setup decides whether the values file needs a top-level `gke` entry. For a Standard cluster, first read the **DNS provider** field on the cluster's page in the Google Cloud console. If it shows Cloud DNS, which Autopilot clusters use, write `gke: {dns: cloudDns}` whether or not NodeLocal DNSCache runs, and skip to command 3.

**1. Does this kube-dns cluster run NodeLocal DNSCache?**

```bash
kubectl -n kube-system get pods
```

Pods named `node-local-dns` mean yes. With kube-dns and no such pods, the file needs no `gke` entry.

**2. Which address goes in the setting?**

```bash
kubectl -n kube-system get svc kube-dns-upstream -o jsonpath='{.spec.clusterIP}'
```

Put the output into `gke: {dns: nodeLocalCache, kubeDnsUpstreamIP: <address>}`. New Standard clusters come with kube-dns plus the cache by default. Omitting the entry on such a cluster doesn't stop the install, but the sandboxes then can't resolve hostnames.

**3. Install.**

```bash
helm install cma \
  oci://us-docker.pkg.dev/anthropic-public-registry/sandboxes/charts/cma-sandboxes \
  --version 0.1.2 \
  --namespace cma \
  -f cma-values.yaml \
  --wait
```

Follow it with the preflight check from the chart's install guide. The guide is `sandboxes/kubernetes/README.md` in the `anthropics/anthropic-cli` repository on GitHub, and it also lists the other settings that depend on the cluster, along with upgrades, key rotation and removal.